**`promptCacheTtl` and `subagentPromptCacheTtl`**

`promptCacheTtl` and `subagentPromptCacheTtl` are Claude Code settings for the prompt cache's TTL (time to live), added in version 2.1.243. They were added for API-key and cloud-provider users, who can use them to keep a 1-hour prompt cache on the main conversation while subagents stay at 5 minutes.